Knowing "when to reach for which" technique is part of what Anthropic sets out to teach Claude Code users who want to multiply themselves with agents. The options under consideration are loops for long-running work, parallel sessions run with git worktrees, custom agents and subagents. Anthropic's Claude Code specialists teach these in the "Claude Code: Advanced" workshop under the topic name "Agent orchestration."